**Can I make a Motion video straight from Claude if I add the Motion plugin? I've got a clip I want to tweak and I'd love to skip switching apps.**

No. Creating and editing videos is done only in the Motion app at https://motion.so, so the tweak to your clip has to happen there. The Motion plugin, which is listed in the Claude marketplace on claude.com, works with things that already exist in Motion. With it you can browse your existing Motion chats, read the messages in them, check the status of an existing job, and retrieve saved video exports with fresh download links. After you edit the clip in the Motion app and an export is saved, the plugin can retrieve that export for you.